**Q: I have a `@tool` function written. What does `create_sdk_mcp_server()` do with it, and what do I pass in?**

A: In the Python Agent SDK, `create_sdk_mcp_server()` groups functions decorated with `@tool` into a server. It is called with three keyword arguments: `name` for the server's name, `version` as a string, and `tools` as a list of the decorated functions themselves.

```python
notifications_server = create_sdk_mcp_server(
    name="notifications", version="1.0.0",
    tools=[send_slack_message],
)
```

One server can hold several tools. Anthropic's agent-sdk-workshop creates a server for each tool category in `02-breakouts/_shared/tool_library.py`, and its `knowledge` server lists both `search_knowledge_base` and `read_document`. In that workshop, keep the returned server in a variable, since the category's entry in the `TOOL_CATALOG` dict refers to it.